**A spare process can't resume, continue or fork a session**

A spare Claude Code process in the TypeScript Agent SDK exists before any session has been assigned to it. Because it has no session yet, asking for `resume`, `continue`, or `forkSession` in its `options` leads to a rejected promise where a `SpareProcess` would otherwise be returned. Leave all three out when calling `prewarm()`, the alpha function (SDK v0.3.282 or later) that creates spares.